The `value` in each `limits` entry of a workspace rate limit update (Claude's Rate Limits API, in the Admin API) decides whether an override is set or removed. An integer of zero or more becomes the workspace's override for that limiter type. `null` removes the override, and the workspace goes back to inheriting the organization's value. If the type had no override, sending `null` has no effect. The first entry here sets and the second clears:

```json
[
  { "type": "requests_per_minute", "value": 2000 },
  { "type": "input_tokens_per_minute", "value": null }
]
```